**What "one cause per diff" buys**

The one-cause-per-diff rule applies when fixing preserved-thinking breaks in a Claude API harness, where edits to sent history invalidate later `thinking` blocks on models such as Claude Fable 5.2. Each cause worth fixing gets a code change of its own. The rule pays off twice. A revert is clean, because backing out one change leaves the other repairs in place. The measured effect is also attributable, because only that one change stands between the before and after numbers.